**Q: Which fields tell me about PDFs, images, batching, JSON output and reasoning when I list Claude models in Terraform?**

They sit under each item's `capabilities` in the Anthropic Terraform provider's `anthropic_models` data source.

- `batch` reports whether the model supports the Batch API.
- `citations` reports whether it supports citation generation.
- `image_input` and `pdf_input` report whether it accepts image and PDF content blocks.
- `structured_outputs` covers structured output, JSON mode and strict tool schemas.
- `effort` gives effort (reasoning_effort) support and the available levels.
- `thinking` gives thinking capability and the supported type configurations.
- `context_management` gives context management support and the available strategies.

The last three go beyond a yes or no, since they also describe levels, type configurations or strategies.